For a spreadsheet whose formulas span several tabs and whose cells both you and Claude can change, start from Claude's Sheets artifact template. For a board where you, your teammates, and Claude work through ideas together, the one to pick is the Whiteboards artifact template. The Free plan includes neither, as these betas cover Pro, Max, Ultra, Team, and Enterprise. Team plans have them enabled by default, while an Enterprise owner must turn them on before members can use them.